**My spreadsheet divides total eval spend by the number of API calls to get each Claude model's unit cost. A teammate says that's wrong. Why?**

Your teammate is right: divide the run cost, the sum of all the calls in a model's run, by the tasks the model completed. Every call is billed, even one that gets the task wrong, so a model's wrong answers add to the cost of each task that the same model does complete. Dividing by calls hides that.

Claude Academy's August 2026 demo shows the method. Claude Haiku 4.5 ran on 50 cases for a run cost of $0.0380 but completed only 42 of them. The divisor is 42, not 50, which gives $0.0009 per completed task at the rates listed then.